**Approving the plan for an eval hill-climbing loop**

Hill-climbing on an eval means improving a Claude-powered app in rounds: run a fixed eval, read the failures, change something in the codebase, and run again. In the `/claude-api hillclimb` workflow, no file is edited until the app's owner has said yes to a plan with three pieces. The plan is produced without being requested, because an approved plan lets the owner leave the loop running without checking on it every twenty minutes.

The first piece is a scope table with two columns, "will change" and "won't touch." One look at it should tell the owner exactly which files and knobs are in play.

| will change | won't touch |
|---|---|
| system prompt | grader code |
| tool descriptions | eval cases |

The second piece decides who applies changes. By default the loop applies each round's change itself and the owner reviews the outcome afterward. The alternative shows every round's diff for a yes or no before the round runs. The answer is stored as `approve_each_round` in `_state.json`, the loop's state file.

The third piece is a short paragraph describing the approach. A typical one says that each round a fresh analyzer reads the train traces (the transcripts of the cases set aside for studying failures) and proposes a single change. The loop then applies that change, reruns the full eval set, and posts a status table. The paragraph also caps the number of rounds, for example at 8 rounds max.